**Q: I just created a cloud environment for Claude Code and haven't touched any settings. Do I have to switch something on before sessions can download packages?**

No. A new environment uses **Limited** network access with the **Allow package managers** checkbox already checked. That combination is what lets cloud sessions reach the default allowed domains, a list covering package registries, version control hosts, container registries, cloud platforms and Anthropic services, among others. The list applies when that checkbox is checked under **Limited**, so look there first if someone has edited the environment. One exception: if your organization has the unified HIPAA configuration applied, consult the network access rules for that configuration to learn which domains sessions can reach.